**Q: My MCP server got a `Mcp-Param-Region` header with a raw line feed in it. Can I strip the line feed and carry on?**

No. SEP-2243, the Model Context Protocol (MCP) proposal on HTTP headers for the Streamable HTTP transport, says a server MUST reject any request whose `Mcp-Param-{Name}` headers contain invalid characters. These headers mirror tool parameters marked with `x-mcp-header`. Allowed characters are visible ASCII (0x21-0x7E), space and horizontal tab. Carriage return, line feed, the null character and anything above 0x7F are prohibited. A conforming client would have Base64-encoded that value:

```text
Mcp-Param-Text: =?base64?bGluZTEKbGluZTI=?=
```

SEP-2243 was created on 2026-02-04 and is now Final. It is kept as a historical record, so the current MCP specification holds the authoritative requirements.